A general counsel has just installed a legal plugin and, before spending time on setup, wants to know what it will keep track of for her team. The employment-legal plugin, in the anthropics/claude-for-legal GitHub repository, answers this during its setup interview, the `cold-start-interview` skill. After the user chooses quick or full setup, the skill has Claude give a one-paragraph orientation naming three things the plugin maintains.

The first is a practice profile, which holds the jurisdictional footprint (the states and countries where the company has employees), termination flags and handbook references. The second is a leave register with deadline alerts. The third is an investigation case file structure. She sees this orientation after starting setup with:

```
/employment-legal:cold-start-interview
```